**`claude_code_desktop_bypass_permissions_enabled`**

This boolean appears in the Claude Compliance API's effective organization settings (GET `/v1/compliance/organizations/{organization_id}/settings`). It is a former admin setting for Claude Code's bypass permissions mode. A value of false does not mean that the mode is blocked. An organization that wants to block bypass permissions mode does so in Claude Code's managed settings, by setting `permissions.disableBypassPermissionsMode` to `disable`.